A deployment object, as it appears in the example response of the Claude API's List Deployments endpoint (Managed Agents beta), has an `id` with the prefix `depl_` and `type: "deployment"`. It also carries `name`, `description`, `status`, `agent` (with `id`, `type` and `version`), `environment_id`, `initial_events`, `schedule`, `budget`, `vault_ids`, `resources`, `metadata`, `async_tools`, `paused_reason`, `archived_at`, `created_at` and `updated_at`. An excerpt:

```json
{
  "id": "depl_011CZkZcDH3vPqd7xnEfwTai",
  "type": "deployment",
  "name": "Daily order report",
  "status": "active",
  "agent": {"id": "agent_011CZkYpogX7uDKUyvBTophP", "type": "agent", "version": 1},
  "environment_id": "env_011CZkZ9X2dpNyB7HsEFoRfW"
}
```